**I've seen people attach a stronger "advisor" model to their agent. Under what condition does that pay on the Claude API?**

The condition is a genuinely weak executor. In this arrangement the executor is the model doing the task and the advisor is a model giving it guidance. Advisors pay off when the executor sits below the lead model's tier, but only down to a floor, so the benefit does not extend to arbitrarily weak executors. In an eval-driven cost-reduction search, this is one of three documented exceptions that make a multi-model topology worth a task-shape preflight. Outside those exceptions such topologies are usually not worth adopting. Measure the advisor setup on your own eval, and compare it with what a single model achieves when you simply change its effort level.